# Review notes: a pull request measured against the MCP AI Contribution Policy

A contributor opens a pull request against a Model Context Protocol (MCP) repository. The entire description reads:

> Fixes the bug. Used AI.

Here is how that description compares with the five things the MCP project asks of AI-assisted contributions.

**Clear disclosure of AI use: incomplete.** AI is mentioned, but the extent is not. A disclosure has to say how much AI did, for instance whether it wrote documentation comments or generated the code. Reviewers need honest disclosure because without it they have difficulty deciding how much scrutiny to apply, and concealing AI assistance disrespects the time they spend on the review.

**Human understanding: not shown.** The author should personally understand what the changes do, and nothing here indicates that.

**Clear rationale: missing.** The author should be able to explain why the change is needed and how it fits within MCP's goals.

**Concrete evidence: missing.** Where applicable, test cases, scenarios or examples should demonstrate the improvement. A test that exercises the bug would serve.

**The author's own analysis: missing.** The project wants to read, in the author's own words, what was tested and what the author is unsure about.

## Risk to the submission

The project reserves the right to close a submission on either of two grounds: it appears not to follow the disclosure policy, or its author does not clearly understand the changes being proposed. This pull request is exposed on both. A fuller disclosure addresses the first ground alone, so the author also needs to show an understanding of the fix.